**Q: I figured the enterprise-search plugin in claude-tag-plugins was basically a Confluence search tool. Is that what it does?**

No. In the `anthropics/claude-tag-plugins` repository, `enterprise-search` searches across all connected sources, reads documents and submits relevance feedback. Confluence has its own plugin, `confluence`, which searches pages, reads, creates and updates content, and covers spaces and comments. Two more document plugins sit alongside them. The `google-drive` plugin searches, reads, uploads and shares files, handles folders, and exports Docs and Sheets. The `notion` plugin covers search, pages, databases, blocks and block children. All four are separate plugins for @claude (Claude Tag), and a workspace installs whichever it uses.